**Overheard at a desk: who touched this Security posture control, and when?**

Mara was looking at two Activity Feed entries from the Compliance API, both of type `org_security_control_attestation_updated`, and asked Teo why only one had an email address.

"Check the actor," Teo said. "A person's change carries a `user_actor`, with fields like `email_address`, `user_id`, `ip_address` and `user_agent`. Your second entry has a `system_actor`, so it was automatic."

"Same activity type for both?"

"Yes. It covers everything that happens to an attestation, the value we save for a control on the Security posture page. `attested`, `changed`, `renewed` and `cleared` are a person recording, changing, resaving or clearing it. `lapsed` is the attestation ending by itself."

Mara pointed at the `lapsed` entry's timestamp. "Then I'll look for whoever edited a setting in that minute."

"Two problems with that. For a person's change, `created_at` is the time of the change. For an automatic one it's when the change was recorded, and that can be later than the change itself. Also, there may be no edit to find. A lapse says that the check result or the control's current value differs from what the attestation was saved against, and Anthropic rewording the value is enough to cause that."

"The first entry is `renewed`. Priya told me she only fixed her comment."

"That fits. Changing a comment takes a new save, and the feed logs it like any other save with the same value."

"Can I read what she wrote from the feed?"

"No. Comments saved with an attestation aren't in it, and no field even indicates that one exists."